After months of watching an AI coding tool make good changes for him, a solo developer wonders whether he can build his own agent on the same foundation instead of starting from nothing.

The Claude Agent SDK is meant for this. Anthropic describes it as a collection of tools that helps developers build agents on top of Claude Code. In other words, Claude Code is the base, and the SDK is what a developer uses to build an agent on it.

Spotify is one company that took this route. According to Anthropic's case study, it integrated the Claude Agent SDK into its Fleet Management infrastructure, its framework for changing many repositories at once, in July 2025. The result was a background coding agent that goes from a natural language prompt to a merged pull request.